**Questions and answers: reading Claude survey results**

Surveys are short in-product questionnaires available in beta on Claude Enterprise plans. During the beta, organizations using customer-managed encryption keys (CMEK) can't use them.

**Where do I see all my surveys at once?**
The Surveys table in the Analytics section lists every survey. Each entry has a status of Live, Scheduled, or Closed, and shows the audience, the window in which the survey runs, the response count, and the response rate.

**Must a survey close before I can read anything?**
No. Open the survey and you'll see results that aggregate while it is live.

**What does the results page show?**
It gives total responses and the response rate, the split between responses from Cowork and from chat, bar charts for multi-select questions, and a feed of written responses.

**Can I read one department's comments separately?**
Yes. Each written response is tagged by group, surface (where the person responded), and date. Filtering the feed by group isolates a single department or team.

**How do I get the data out of Claude?**
Export the survey as a CSV file from Analytics > Surveys. Every response becomes one row.

**What is in each row?**
A row holds the submission time, the user's email, their group, the surface where they responded, and one column for each question. When a question is multi-select, the chosen answers share a cell and are separated by semicolons.